Roughly 40-50% of study time goes to the topics likely to anchor the exam, 30-40% to supporting topics, and 10-20% to topics covered in class but historically under-represented, kept just in case. These tiers are labeled Heavy, Moderate and Sanity check, and topics are sorted into them using past exam patterns together with what the current syllabus covers. The split is the study emphasis recommendation of `exam-forecast`, a skill in the law-student plugin of Anthropic's claude-for-legal GitHub repository.